Samples for an organoid study were prepared and sequenced in several separate rounds, and the bioinformatician pooling them wants her model of cell trajectories to know which round each cell came from.

According to the veloVI reference in the scvi-tools skill of Anthropic's bio-research plugin, traditional RNA velocity methods such as velocyto and scVelo don't handle batch effects. For multi-batch data, it makes veloVI batch-aware with one addition to the setup call: `batch_key="batch"`, placed alongside the spliced (mature mRNA) and unspliced (intron-containing) layers. The model is then created and trained:

```python
scvi.model.VELOVI.setup_anndata(
    adata,
    spliced_layer="spliced",
    unspliced_layer="unspliced",
    batch_key="batch"
)

model = scvi.model.VELOVI(adata)
model.train()
```

In this batch-aware example, `model.train()` is called with no arguments, unlike the document's main workflow, which passes an epoch limit and early stopping.